**Let the token header choose the verification key**

Faced with several published keys, an app using the beta sign-in with Claude feature reads the ID token's header, which carries the `kid` and `alg` of the key that produced the signature. It then finds the published key labeled with the same pair. That key is an RSA key for RS256, or a P-256 elliptic curve key for ES256. The set being searched is the one at the discovery document's `jwks_uri`.